A museum's archive tool keeps IDs for hundreds of catalog documents stored on Claude Platform for its agent sessions. To look up a single document's record, the developer's code lists every file on the account and loops until it finds a match. The Files API, which manages files used with Managed Agents sessions, has a Get Metadata operation that addresses one file by ID.

The request is `GET /v1/files/{id}`. In the TypeScript SDK the method is `retrieveMetadata`, under the beta namespace:

```ts
const metadata = await client.beta.files.retrieveMetadata(id);
```

Here `id` is the stored file ID of the catalog document. Two neighboring operations use similar paths and are easy to confuse with it. Adding `/content`, as in `GET /v1/files/{id}/content`, downloads the file itself. Sending `DELETE` to `/v1/files/{id}` removes the file. For the archive's record lookup, the plain `GET` on the ID is the right call.